**Our cheap-tier route runs Claude Haiku 4.5. How do we give it some reasoning on harder tickets?**

Use manual extended thinking, the one thinking mode that Claude Haiku 4.5 (`claude-haiku-4-5-20251001`) has. Thinking is off by default on this model, so the Messages API request must set `thinking: {"type": "enabled", "budget_tokens": N}`, where `N` is the target number of thinking tokens. Adaptive thinking isn't an option on it.

Two other models share this setup, with availability caveats. Claude Opus 4.5 (`claude-opus-4-5-20251101`) is manual-only and deprecated on Anthropic-operated platforms. Claude Sonnet 4.5 is manual-only and retired, except on Amazon Bedrock (`bedrock-runtime`). Both also think only when `thinking` is set.